**Switching off Claude's Google Cloud access**

A marketing agency has wrapped up a campaign, and its operations lead, Beatriz, wants Claude to stop reaching the campaign's Google Cloud project. Some Slack threads from the work are still active, and she wonders whether each one needs closing.

It doesn't. She disconnects the Claude Tag Google Cloud identity on the **Federated agent access** page, under **Claude Tag** in the admin settings sidebar. In the **Cloud roles** table she clicks **Remove** in the identity's row, then **Remove role** in the confirmation. Claude stops using the identity within about a minute, in existing threads as well as new ones, and the connection is removed from its access bundle.

One thing lingers: a Google credential from an earlier token exchange stays valid with Google until it expires.